Suppose you want Claude Code's classifier to look at shell commands that a narrow rule like `Bash(npm test)` would otherwise approve first. You can suspend your Bash and PowerShell allow rules for auto mode, and for plan mode while the classifier is reviewing commands. Expect added delay, since each command that depended solely on an allow rule now waits for the classifier to decide. The switch is `autoMode.classifyAllShell`:

```json
{
  "autoMode": {
    "classifyAllShell": true
  }
}
```